**Q: Can Claude Managed Agents definitions live in git next to my application code, or do they exist only on Anthropic's side?**

They can live in your repository. The `ant` CLI, the command-line tool for the Claude API, has a command named `ant apply` for managing resources as code. You keep Claude Managed Agents resources, including agents, environments and other resource types, as files in the repository, for example an agent in `./agents/summarizer.md`. Because those definitions are ordinary files, you version-control them the same way you version-control the rest of the project. After `ant apply` has run, the IDs of the applied resources are available in `claude-lock.json`, and you can use the agent and environment IDs from that file to start a session from the shell.